**We share a style guide across agents as a memory store with `access: "read_only"`. In a self-hosted sandbox the agent has a shell, so can't it corrupt the shared copy?**

The shared copy is safe; only the local one can drift. In a self-hosted Claude Managed Agents sandbox, the `write` and `edit` tools refuse changes under a read-only store's directory. Those refusals come back as tool errors, the only memory errors that ever reach the agent. Nothing from that directory uploads, and the memory-store endpoints also reject writes made with the session's `secret`.

The gap is `bash`, whose edits aren't blocked locally. A shell command can alter the sandbox's copy of your style guide, but that edit never syncs to the store, and the next remote change overwrites it.